**`dataset.json`: the saved evaluation dataset**

`dataset.json` is the file in which the Claude Academy course "Claude with Amazon Bedrock" stores the test cases that Claude generated for a prompt evaluation. Saving them avoids regenerating the dataset constantly. In this Python code, `generate_dataset()` is the course's function that asks Claude for test tasks and returns the parsed JSON:

```python
dataset = generate_dataset()
with open("dataset.json", "w") as f:
    json.dump(dataset, f, indent=2)
```

The call to `json.dump` writes the dataset to the file with an indent of 2.